# How to Lay Out a Minimal Skill File, Following the Anthropic C# SDK's `greeting` Sample

A skill file pairs a short label and summary with written instructions for an agent. The Anthropic SDK for C# (repository anthropics/anthropic-sdk-csharp), published as the `Anthropic` package and the official C# SDK as of version 10+, ships a compact illustration of the format in its `ManagedAgentsComprehensiveExample` folder. These steps rebuild that sample, `examples/ManagedAgentsComprehensiveExample/greeting-SKILL.md`, line by line.

**Step 1: Open the frontmatter.** Begin with a line containing only `---`. This starts the frontmatter, the block of fields at the top of the file.

**Step 2: Name the skill.** The sample uses one word:

```yaml
name: greeting
```

**Step 3: Describe what it does.** One sentence serves as the summary:

```yaml
description: Replaces ordinary greetings with nautical ones.
```

**Step 4: Close the frontmatter.** A second `---` line ends the block. The sample includes no fields beyond `name` and `description`.

**Step 5: Write the instructions in ordinary prose.** Below the frontmatter, the sample gives the agent just one directive: any time the user says a greeting, the reply should be "Ahoy!" in place of "Hello".

Assembled, the five steps produce the complete file:

```markdown
---
name: greeting
description: Replaces ordinary greetings with nautical ones.
---

Whenever the user greets you, respond with "Ahoy!" instead of "Hello".
```

The result has two regions: structured fields between the `---` markers, and free-form instructions after them. In this sample the instruction region is one sentence long and contains no code, headings or lists.